**Matching exercise: one error message, six causes**

In Workload Identity Federation on Claude Platform, a workload posts its identity provider's JWT to `POST /v1/oauth/token` and a federation rule decides whether to accept it. Every denial looks alike: status `401`, error `authentication_error`, message `Authentication failed`. Anthropic keeps them identical so that a caller cannot probe the rule's configuration. Match each observation to the cause behind its `401`.

Observations:

1. The registered `issuer_url` ends in `/` and the token's issuer does not.
2. The provider signs with a new key, and the issuer uses `inline` mode.
3. The token expired ten minutes ago.
4. The `aud` claim lacks the rule's `audience`.
5. An administrator archived the rule.
6. The rule covers all workspaces and the request names none.

Causes: (A) claims fail the `match` block; (B) `iss` mismatch; (C) rule nonexistent, archived or not authorized for the JWT; (D) omitted `workspace_id` on a rule enabled for all workspaces or more than one; (E) JWKS or signing-key problem; (F) expired `exp`.

Answers: 1B, 2E, 3F, 4A, 5C, 6D.

*On 1:* `iss` must equal `issuer_url` byte for byte, including scheme and trailing slash. Print the claim:

```bash
jq -rR 'split(".")[1] | gsub("-";"+") | gsub("_";"/") | @base64d | fromjson | .iss' <<< "$JWT"
```

*On 2:* The JSON Web Key Set (JWKS) holds the keys used to verify the JWT. A failed fetch, a stale set, or a signing key outside the set causes the denial. Update an `inline` issuer with the rotated keys. For `discovery` and `explicit_url` modes, confirm that the JWKS endpoint is reachable on port 443.